A self-hosted sandbox on Claude Models on Google Cloud (Anthropic managed) is a beta feature with three restrictions. First, neither `ant beta:worker` nor the SDK worker helpers are supported, so you write the worker yourself against the Environments Work endpoints. Second, that worker authenticates with Google Cloud credentials and not with an environment key. Third, the sessions it serves cannot use memory stores.